"Use YYYY/MM/DD.", "Respond True or False." and "Answer A, B, C, or D and nothing else." are sample instructions that pin down the output format inside an evaluation question whose answer could be written many ways. They are needed because direct string comparison is the verification method. The answer itself is one value, for example a timestamp, boolean, number, URL, title, email address, file name, multiple-choice letter, or a user or channel ID or name, with no special formatting or complex structured output required. Anthropic's MCP Server Evaluation Guide, in the mcp-builder skill of the anthropics/skills repository, sets these rules.